Promotional credits may show a healthy amount in the Claude Console while one tool still asks for funds. That happens when an organization's only balance is the monthly API credit from a Claude Max, Ultra, or Team plan and the request is for a product outside its coverage. Claude Code is such a product, and a session under those conditions shows this line:

```text
Credit balance too low · Add funds: https://platform.claude.com/spending/billing
```

The included credits remain usable for covered products such as the Claude API and the Claude Agent SDK.